**A `401` after replacing the server API key**

Clients of self-hosted Claude Managed Agents receive a `401` error if they keep sending the sample key once the servers have restarted with a new one. The replacement is required for upgrades from 0.17.0 or earlier, because the new release refuses to start with that publicly known value. Create the new key with `openssl rand -hex 32` and make the change on the running release at a time with no active session. The value to get rid of is `<pick-a-strong-server-api-key>`.